AI payback matters less when a portfolio company is 12 months from exit, so the hold period remaining for each company is something Claude is told to ask about at the start if the materials leave it unclear. Under the same condition, Claude also asks whether any company in the portfolio has already deployed something that worked. Both up-front questions come from the `ai-readiness` skill in Anthropic's anthropics/financial-services repository.